**Claude put a draft in my Slack and never checked with me first. Could it send messages the same way?**

Sending still asks, and only drafts changed. Claude Desktop v20.12914.0 (2026-12-31) altered Slack drafts in chats and tasks on the user's computer for third-party (3P) deployments. Outside Auto mode, Claude saves a draft in your own Slack without asking. Before it sends a message, it still asks you.

If your organization would rather have a prompt for drafts too, an administrator can set the `slack_send_message_draft` tool to `ask` in the `toolPolicy` setting. Claude then asks before it saves a draft.